A lab administrator shares one workstation among several projects and doesn't want an agent's job to take all of its processor and RAM. The agent runs through the NVIDIA OpenShell quickstart for Claude Managed Agents in `anthropics/claude-quickstarts`, which gives every session its own sandbox on that machine.

By default the quickstart sets no resource limits. The variable `SANDBOX_CREATE_ARGS` passes flags through to `openshell sandbox create`, so she starts the sandbox side like this:

```sh
SANDBOX_CREATE_ARGS="--cpu 2 --memory 4Gi" ./start.sh
```

She has one thing to check first. Rootless Docker without cgroup delegation accepts both `--cpu` and `--memory` and enforces neither. On such a host the flags being accepted is no sign that the sandboxes are capped.